**`execution_file` and the shape of the execution log**

`execution_file` is an output of the Claude Code Base Action that gives the path to Claude Code's execution log. The log is a JSON array of top-level events written by the SDK, and each event has a `type` field. An event whose `type` is `'result'` carries the final answer in its `result` string. Events whose `type` is `'assistant'` nest their text under `message.content`, in blocks of type `'text'`. With `entry` as one element of the array, the README's example tests for a result event this way:

```js
if (entry?.type === 'result' && typeof entry.result === 'string') {
  review = entry.result;
  break;
}
```